**Total beginner here. I just installed the Atlan plugin for Claude Code. How do I log in so it can reach my data catalog?**

Run the following command in Claude Code after the installation:

```
/mcp
```

The command opens a browser-based login flow, where you authenticate. The Atlan plugin uses OAuth 2.1 for this step, which means there is no API key to enter. When the login is done, you can work with your Atlan data catalog through natural language prompts, for instance "List all data products in the Finance domain".